Among its steps for Zoom Contact Center API 401 errors, the Zoom plugin's Contact Center reference covers account context and token refresh. It advises confirming that the account context did not drift, noting that owner or admin reassignment can break behavior. It also advises regenerating the token after any change to scopes or roles.